With only a small server to spare, a school's IT technician wants to collect the sound, the transcript and the chat messages from staff Zoom meetings. The comparison in the Zoom plugin in Anthropic's knowledge-work-plugins repository lays out what each kind of bot receives and how heavy it is to run. An RTMS (Real-Time Media Streams) bot gets audio, video, text, share and chat via WebSocket, and its resource usage is lower because it needs only WebSockets. A Meeting SDK bot gets raw audio, video and share via the SDK, and its resource usage is higher because it runs the full SDK. RTMS matches both of the technician's needs. The plugin's RTMS example subscribes to all five streams on the media WebSocket:

```javascript
mediaWs.send(JSON.stringify({
    type: 'subscribe',
    streams: ['audio', 'video', 'transcription', 'share', 'chat']
}));
```